Complaints about failed payments arrived overnight, and a product manager at a retail company wants to know what went wrong before the morning meeting. She would like to put the question to the logs in ordinary words.

With the connector for Sazabi, an AI-native observability and security platform listed in the Claude marketplace, Claude can work directly with a user's production data. One thing this allows is asking questions about logs in plain English. The listing's own example matches her situation closely: "why did checkout errors spike last night?" Once the connector is added through the "Add to Claude" link on Sazabi's marketplace page, she can type a question like that to Claude, which can draw on the production logs that Sazabi ingests.